**Q: Looking at a retrieved Managed Agents session, how can I tell Anthropic's skills apart from custom ones?**

Check the `type` of each entry in `agent.skills`. In the example response of the Claude API's beta Get Session endpoint (`GET /v1/sessions/{session_id}`), every skill entry has `skill_id`, `type` and `version`:

```json
"skills": [
  {
    "skill_id": "xlsx",
    "type": "anthropic",
    "version": "1"
  },
  {
    "skill_id": "skill_011CZkZFNu9hAbo3jZPRgTmx",
    "type": "custom",
    "version": "2"
  }
]
```

The Anthropic skill has `type: "anthropic"` and the short ID `xlsx`. The custom skill has `type: "custom"` and an ID beginning with `skill_`. Both `version` values are strings.